**Margin notes on an infrastructure agent proposal**

A platform team proposed an agent on `claude-fable-5-2` built with async tools on the Claude Messages API. With that feature, a slow call gets a running result (`status: "running"`) first and its outcome in a later result. A reviewer annotated five lines.

> "Ticket lookups through the MCP connector stay open while Claude plans."

They can't. Calls to MCP connector tools and to server tools are never async, and neither is a call to the wait tool, which Claude uses to pause for a result.

> "Claude's code loops over hosts and calls `scan_host`, each call marked running."

That is programmatic tool calling, and a call made by Claude's code can't be async.

> "Weekly audits reuse the same requests via batch processing."

Async tools aren't available with batch processing, nor with compaction on demand. The proposal should also account for the limits that apply with programmatic tool calling, the MCP connector, server tools, the `thread` field and server-side fallback.

> "The prompt tells Claude to deploy only after `safety_check` passes."

A prompt isn't enough. `claude-fable-5-2` keeps working while `safety_check` runs and can call `deploy` before the check has passed. The application code behind `deploy` must verify the check itself. Safe handling of tool output matters most for risky steps like deploys and payments.

> "The design works for any model and any organization."

There are two exceptions. A request with the wait tool, a running result or a late result returns a 400 error on a model older than Claude Opus 4.8. It returns the same status for an organization with HIPAA readiness enabled, where async tools aren't available.